A student building her first MCP client capitalizes the marker on encoded header values because it seems easier to spot in logs. Her client sends `=?BASE64?SGVsbG8=?=`, and the server never turns it into `"Hello"`.

The server is behaving correctly. SEP-2243 (created 2026-02-04, Final), which standardizes HTTP headers for the Model Context Protocol's Streamable HTTP transport, recognizes the Base64 prefix only in lowercase. A non-lowercase prefix makes the server treat the whole string as a literal value rather than as Base64. Header names are case-insensitive, so `mcp-method` and `MCP-METHOD` are both accepted, but that tolerance does not extend to this prefix inside the value. The fix is to send `=?base64?SGVsbG8=?=`, which the server decodes and validates. For requirements that may have changed after finalization, the current MCP specification is the authority.